**I thought hooking Google Calendar up to Claude was a paid perk. I'm on Free, and my coworker on our company's Team plan can't even find it. What's going on?**

You can use it on Free. The Google Calendar connector is offered on every Claude plan: Free, Pro, Max, Ultra, Team, and Enterprise.

Your coworker's situation most likely comes from how organization plans work. On Team and Enterprise, Google Calendar stays out of a member's connector list until an Owner or Primary Owner enables it for the organization. Your coworker should ask someone with one of those roles to enable it. After that, Google Calendar shows up in the list and your coworker can connect their Google account.